A web endpoint that builds a fresh agent every time a user hits it is misusing Claude Managed Agents. Because an agent persists once it has been made, the intended pattern is to create it a single time, keep the returned ID, and hand that ID to every later session. In Python terms, the per-request path should contain `client.beta.sessions.create` and nothing that creates agents. For production systems, the call to move out of that path and into setup is `client.beta.agents.create`.